**`advisor-tool-2026-03-01` on first and later turns**

`advisor-tool-2026-03-01` identifies the beta for the Claude API advisor tool, which lets the request's model consult a second Claude model. In the Python SDK it goes in `betas`:

```python
client.beta.messages.create(
    ...,  # other request arguments
    betas=["advisor-tool-2026-03-01"],
)
```

It can alternatively be sent as the `anthropic-beta` header. Later turns need it too, including those where the advisor tool no longer appears in `tools`, because it is what gets the `advisor_tool_result` blocks (the results of earlier consultations) in the history accepted.